**Screenshots, PDFs and big tables are eating my Claude API budget. Options?**

*I currently put everything straight into context at full size.*

Treat the two kinds of input separately. For images, downscale to the resolution the task actually needs. For tables and PDFs, pair the Files API with code execution, which gives Claude a sandbox where code can extract from the file or compute over it, in place of loading the whole thing into context. Before adopting the second approach, ask whether there is anything to extract or calculate. Summing a column in a large table qualifies. When a task involves no extraction or computation, the sandbox only adds tokens, and you should leave code execution out.